**Q: I write my Agent Skill's instructions with ALWAYS and NEVER in capitals so they get obeyed. Is that the most reliable style?**

It isn't. In an Agent Skill, reasoning-based instructions work better than rigid directives, because models follow instructions more reliably when they understand the purpose. Compare the two patterns:

- Rigid: "ALWAYS do X, NEVER do Y"
- Reasoning-based: "Do X because Y tends to cause Z"

The second form tells the model why the instruction exists. Rewrite your directives so that each one carries its reason. When you ask an LLM to propose improvements to your `SKILL.md` from eval results, give it this "explain the why" guideline too.